`inference_data_privacy` in a Claude Admin API Create Workspace request attaches a customer-owned Amazon S3 bucket as the workspace is made. Java and PHP spell it `inferenceDataPrivacy`, while C# and Go use `InferenceDataPrivacy`. The resulting workspace uses Enterprise Frontier Safeguards (EFS, beta) even if the organization has Legacy Zero Data Retention, though the attach doesn't take effect right away. The first successful attach ties the bucket to the organization, which should be treated as permanent. The settings match an attach request, shown here as a Python dictionary:

```python
inference_data_privacy = {
    "safeguards_storage": {
        "type": "external",
        "external_storage_id": "estrg_01SDCCSbTxrXDpWc1phhtcfK",
    },
    "human_review": {"type": "disabled"},
}
```